**Typing the headers for a legacy tunnel certificate client**

While adding type definitions to an aging internal client, Rosalind reaches the function that fetches one certificate from an MCP tunnel. She has to decide which request headers it models and what shape each one has.

The function calls the Claude Admin API's Get Tunnel Certificate endpoint, `GET /v1/organizations/tunnels/{tunnel_id}/certificates/{certificate_id}`, which is in beta. It defines two headers. `anthropic-version` is an optional string. `anthropic-beta` is an array of `AnthropicBeta` values, so her type should be a list rather than a single string. On the wire they can look like this:

```
anthropic-version: 2026-10-21
anthropic-beta: mcp-tunnels-2026-05-19
```

Rosalind should mark the function as deprecated, because the endpoint is. Existing integrations work with that beta value and the `org:manage_tunnels` scope during the migration window, and then the endpoint will be removed. `/v1/tunnels` on the Claude API supersedes it.